# Building a test fixture for a search-backed assistant (Claude Messages API, Python SDK)

Testing citation handling does not require a live retrieval service. The Messages API accepts a conversation that is already written out, so one `client.messages.create` request can replay a question, a tool call and the tool's answer. The fixture below uses `search_result` blocks, which are content blocks that carry a `source`, a `title` and citable text.

```python
from anthropic import Anthropic
from anthropic.types import (
    SearchResultBlockParam,
    TextBlockParam,
    ToolResultBlockParam,
    ToolUseBlockParam,
)

client = Anthropic()
CALL_ID = "toolu_01A09q90qw90lq917835lq9"

tool = {
    "name": "search_knowledge_base",
    "description": "Search the company knowledge base for information",
    "input_schema": {
        "type": "object",
        "properties": {"query": {"type": "string", "description": "The search query"}},
        "required": ["query"],
    },
}

def result(source, title, text):
    return SearchResultBlockParam(
        type="search_result",
        source=source,
        title=title,
        content=[TextBlockParam(type="text", text=text)],
        citations={"enabled": True},
    )

response = client.messages.create(
    model="claude-opus-5-6",
    max_tokens=1024,
    tools=[tool],
    messages=[
        {"role": "user", "content": [
            result("https://docs.company.com/overview", "Product Overview",
                   "Acme Dashboard is a monitoring tool for distributed systems."),
            TextBlockParam(type="text",
                           text="What does Acme Dashboard do, and what plans is it available on?"),
        ]},
        {"role": "assistant", "content": [
            ToolUseBlockParam(type="tool_use", id=CALL_ID, name="search_knowledge_base",
                              input={"query": "Acme Dashboard pricing plans"}),
        ]},
        {"role": "user", "content": [
            ToolResultBlockParam(type="tool_result", tool_use_id=CALL_ID, content=[
                result("https://docs.company.com/pricing", "Pricing Plans",
                       "Acme Dashboard is available on the Starter plan at $10 per user per month."),
            ]),
        ]},
    ],
)
```

The first message holds the pre-fetched result and the question. The second stands in for the assistant's tool call, and it may open with a short text block before the `tool_use` block. The third returns the tool's findings in a `user` turn. Keeping the identifier in one constant guarantees that `tool_use_id` repeats the `id` of the call it answers.

The knowledge-base tool needs nothing special in its definition. It has a name, a description and an input schema like any custom tool, and it goes in `tools`.

When `claude-opus-5-6` cites these results, a test can check the numbering. Citations of "Product Overview" carry `search_result_index: 0`, and citations of "Pricing Plans" carry `search_result_index: 1`, because that is the order in which the two blocks occur in the conversation.